**Q: Suppose Anthropic's safety classifier checks one of our Claude API prompts on Monday and an employee opens that prompt on Wednesday. How many access events should Access Transparency give us?**

One, for the Wednesday view. Access Transparency, available to eligible customers, records human access to your covered content by writing an `anthropic_access` activity to your Compliance API Activity Feed. A classifier running on your traffic is automated processing, and automated processing generates no `anthropic_access` event. If no human reviewer at Anthropic ever opened that prompt, the Monday check would leave no access event behind. Expect the Wednesday event within 2 business days of the view. Preservation is tracked separately: a `cmek_preserve` event is written if the content is preserved, whether a reviewer or an automated pipeline initiated that.